**The Claude for Government setup wizard**

The setup wizard guides a tenant administrator, one step at a time, through configuring a new Claude for Government tenant. Its entry point is the **Resume setup** banner, displayed above the navigation in the tenant admin portal. The banner stays in place until the tenant has been fully set up.